On Monday morning, an analyst's script at a consulting firm moved a Claude project's client label from one account to another. At lunch, the report showed that morning's usage under the old client, with some under no client at all. She suspects that the update failed and is about to rewrite the script.

The script may be fine. The label is a project tag, set through the Claude Admin API (beta, header `ce-project-tags-2026-10-09`), and a tag change can take some hours to reach reports. During that time, reports can show later usage under the previous value or under no value. Reports usually correct this within 1 or 2 days.

To check what the project carries, she can call Get Project Tags, `GET /projects/{claude_project_id}/tags` under `https://api.anthropic.com/v1/organizations/apps`. For client chargebacks, she should wait out those 1 or 2 days before relying on figures from around the change.